**Is there a special beta flag for the advisor feature in Claude Managed Agents? I'd also like to know if my installed Python SDK is new enough.**

You use the standard Managed Agents beta header, `managed-agents-2026-04-01`. The advisor entry, `{"type": "advisor", "model": ...}`, names a more capable model that the working model can consult mid-turn, and it lives in the agent's `multiagent` block under that header. The version to check is the SDK: the typed roster shape requires the Python package `anthropic` at 0.121.0 or later. Upgrade, then pass the header through `betas` on your calls.

```bash
pip install -U "anthropic>=0.121.0"
```

```python
import anthropic

BETAS = ["managed-agents-2026-04-01"]
client = anthropic.Anthropic()
```